# One arithmetic prompt, three languages: setup, loop and ending

Sending "What is 15 + 27?" to Claude Opus 5.6 with a sum tool shows how streaming tool runner programs divide into a setup, a loop and an ending. The tool runner is a beta SDK feature that runs tools for you. The tool variables below are defined elsewhere, and `client` is the SDK client.

## Setup

Python puts everything, tools included, in one keyword list:

```python
runner = client.beta.messages.tool_runner(
    model="claude-opus-5-6",
    max_tokens=1024,
    tools=[calculate_sum],
    messages=[{"role": "user", "content": "What is 15 + 27?"}],
    stream=True,
)
```

C# supplies the tools apart from the request, as argument two:

```csharp
var runner = client.Beta.Messages.ToolRunner(
    new MessageCreateParams
    {
        Model = Model.ClaudeOpus5_6,
        MaxTokens = 1024,
        Messages = [new BetaUserMessageParam { Content = "What is 15 + 27?" }],
    },
    [calculateSumTool]
);
```

TypeScript passes `stream: true` to `client.beta.messages.toolRunner`.

## Loop

In Python and in TypeScript, iterating a streaming runner yields `BetaMessageStream` objects. Each can be iterated for events and asked for its accumulated message.

```python
for message_stream in runner:
    for event in message_stream:
        print("event:", event)
    print("message:", message_stream.get_final_message())
```

```typescript
for await (const messageStream of runner) {
  for await (const event of messageStream) {
    console.log("event:", event);
  }
  console.log("message:", await messageStream.finalMessage());
}
```

The names differ by more than casing: Python's method starts with `get_`, and TypeScript's `finalMessage()` has no such prefix and is awaited. C# reaches its streams through `runner.Streaming()`, a nested async sequence with an inner stream per API call, read by one `await foreach` inside another.

## Ending

After the outer loop, the Python program calls a method, `print(runner.until_done())`. The TypeScript program calls nothing on the runner and awaits it directly, `console.log(await runner)`.